To confirm that the Claude API deleted an external key config, check for HTTP 200 from the beta organization endpoint Delete External Key and read the JSON body. The removed key's ID comes back in `external_key_id` (and also in the deprecated `id`), while `type` identifies the result as `"external_key_deleted"`.

```json
{"id": "ekey_01AbCdEfGhIjKlMnOpQrStUv", "external_key_id": "ekey_01AbCdEfGhIjKlMnOpQrStUv", "type": "external_key_deleted"}
```